**Q: Headless Claude Code job, nobody around to answer permission prompts. What flag do I want?**

Use `--permission-prompts none`, which Claude Code 2.1.259 (September 2, 2026) added for unattended headless hosts:

```
claude -p "Summarize the failing tests" --permission-prompts none
```

With this flag, anything that would prompt is denied automatically. It does not approve those actions, and it does not replace your permission mode. The active permission mode, including auto mode, keeps deciding, and the flag only settles the cases that would otherwise have gone to a person as a prompt. If the job depends on an action that would prompt, expect that action to be denied under this flag.